When you no longer want vulnerability scanning installed in Claude Code, a single terminal command takes it out:

```bash
claude plugin uninstall claude-security
```

That removes the Claude Security plugin. If you are already at the Claude Code prompt and prefer a menu to a shell command, the `/plugin` menu offers an uninstall for the same plugin.